A novel-editing tool inserts style instructions mid-chat. When the author changes tone, it overwrites the old instruction, and it deletes one-off notes after each reply. Cache hits drop and some requests return 400.

Those instructions are mid-conversation system messages (`role: "system"` entries in `messages`) on the Claude Messages API, supported on models such as `claude-opus-5-6`. Editing or removing one already sent invalidates the prompt cache from that point on. On models with preserved thinking, it also invalidates every later thinking block, and the request can get a 400 error.

To change tone, append a new system message. For single-reply guidance, send a turn-scoped message from the start (beta header `mid-conversation-system-clear-at-2026-08-21`) and leave it in place. It stops reaching the model once a later user message exists:

```json
{
  "role": "system",
  "clear_at": "next_user_message",
  "content": "For this reply, list typos only."
}
```